**My confirmation list for Claude Opus 4.6 only covers deletes. Surely that's the whole danger zone?**

Deletes are one category of three, and you also want a rule against shortcuts. A fuller prompt passage reads:

```text
Examples of actions that warrant confirmation:
- Destructive operations: deleting files or branches, dropping database tables, rm -rf
- Hard to reverse operations: git push --force, git reset --hard, amending published commits
- Operations visible to others: pushing code, commenting on PRs/issues, sending
messages, modifying shared infrastructure

When encountering obstacles, do not use destructive actions as a shortcut. For example,
don't bypass safety checks (e.g. --no-verify) or discard unfamiliar files that may be
in-progress work.
```

A comment on a pull request removes nothing, yet it appears because other people see it. The closing paragraph tells Claude Opus 4.6 what not to do when blocked: skip safety checks or throw out unfamiliar files.